Kwame, a marketing lead at a software startup, has been paying for Claude Pro on his work email for months. Two colleagues keep asking him to run prompts for them, and he pastes the answers back into chat messages. He would like them to have their own access under one company account.

The Claude Team plan is meant for groups of two or more members, and Kwame can upgrade to it from the account that he already has. Anyone with a Free, Pro or Max account on their work email can do so. He signs in to his account, visits claude.ai/upgrade and follows the steps to create his Team.

One thing to watch for in those steps is a checkbox labeled "Keep your personal account separate". If it appears and stays unchecked, his existing organization is upgraded in place, and content moved into the organization can't be moved back to a personal account.